**Handover note to the new administrator of our Claude Platform account**

Welcome. Two requests will reach you often, "protect us from a runaway bill" and "make our tasks cheaper", and they call for different tools.

*Protection.* A workspace spend limit is the final backstop for everything spent in one workspace. Several of our teams run Managed Agents sessions in the Default Workspace, and on that workspace the limit can miss some usage, including those sessions. Keep the organization's spend limit configured, because it covers what slips past. Teams can also put a session budget on each Managed Agents session. Tell them plainly that session budgets and spend limits contain losses and do not reduce the price of any task.

*Cheaper tasks.* Among the budget controls, the one that saves money is the task budget, a token allowance shown to Claude so that it paces its own work. When a team asks about it, walk them through these questions:

1. Is their model supported? The feature is in beta and is missing from some current models, so this comes before any wiring.
2. Does their integration meet the streaming requirement?
3. Have they measured unbudgeted token spend per task? The 99th percentile of that distribution is the recommended opening value, to be tested higher or lower.
4. Is the value at or above the documented floor? Anything lower is rejected.
5. Does their code fix the budget on the first request? One team planned to shrink it as each task progressed. A mid-task change invalidates the cache, so I asked them to pick a single value per task.